Months ago, a marketing coordinator named Lena tried to attach her campaign's budget label to a single conversation in Claude and found no way to do it. A colleague now tells her it can be done, and she wonders whether she overlooked something back then.

She didn't. Until Anthropic's beta of tags on chats and sessions, announced December 11, 2026, projects were the only thing in Claude that could take tags. The beta extends tagging to a chat, a Claude Code session, or a Cowork task, each of which can carry a cost code such as CC-1042. It is offered to eligible organizations on Claude Enterprise, and it stays off until an Owner enables it. After that, Lena can choose + > Tags in the message box or type /tags and pick a value.